**Normalizing identifiers before a tag request**

A helper that lowercases identifiers or splits them into parts has no place in front of a project tag call to the Claude Admin API (beta). The project's identifier must reach the API unchanged, and code should assume nothing about its internal structure. In a request like `GET /projects/{claude_project_id}/tags`, that means handling the project ID as an opaque string.